**Q: Can QuickDesign's CLI upscale a clip I already have? How would I keep track of the job?**

It can. `@quickdesign/cli` has a `video upscale` command that takes the video's URL and a provider, either Topaz (`topaz`) or ByteDance (`bytedance`). The `--factor`, `--wait` and `-o` flags are optional.

```text
quickdesign video upscale --video <url> --provider <topaz|bytedance> [--factor] [--wait] [-o path]
```

Upscale jobs have their own tracking commands under `video`. `upscale-status <jobId>` is a one-shot status check, `upscale-wait <jobId> [--timeout] [-o path]` resumes polling on an upscale job, and `upscale-history [--limit]` lists upscale jobs.